How access is managed in Claude Desktop on third-party (3P), which routes inference through a provider the organization sets up, depends on how the deployment is configured. If it is configured through mobile device management (MDM) or a bootstrap server, access is handled in that channel. Setting permission policies per group, assigning administrator roles, connecting SCIM and single sign-on, and adding users and groups from **Organization settings** on claude.ai are tasks done with the web-based Enterprise Admin Console.